**Finding out which past bugs code review would have caught**

A team that wants to tune the rules of Claude Code's `/code-review` command can start from its own history of bugs and ask which ones the review would have caught. Anthropic introduced a command that answers this question on December 14, 2026. It arrived in Claude Code as a beta, and its name is `/eval-builder`.